# Choosing resources for a Claude Managed Agents deployment

The `resources` array of a deployment in Claude Managed Agents (beta) decides what is mounted or attached for every session that the deployment creates. Three types exist, and one condition comes before all of them.

**Is the environment self-hosted?** A self-hosted environment cannot mount resources. A deployment that configures `resources` on one can be auto-paused after a failed scheduled run, with `paused_reason.error.type` set to `self_hosted_resources_unsupported_error`. Check the environment before picking a type.

**The agent needs code from GitHub.** Use `github_repository` and give it the repository `url`. An optional `checkout` picks a branch or commit. The agent finds the repository under `/workspace/<repo-name>` unless `mount_path` names another location.

**The agent needs a file that was already uploaded.** Use `file` with that file's `file_id`. The mount defaults to `/mnt/session/uploads/<file_id>`. When the initial message refers to the file by a readable path, set `mount_path` to that path.

**The agent needs a memory store.** Use `memory_store` with a `memory_store_id` of the form `memstore_...`. Only stores in the caller's own organization and workspace qualify. Two further choices follow:

- *Should sessions be able to write to it?* The default for `access` is `read_write`. Choose `read_only` when the agent should only consult the store, which is then mounted as a read-only filesystem.
- *Does the agent need to be told how to use it?* Put that guidance in `instructions`, a per-attachment text of at most 4096 characters that is rendered into the memory section of the system prompt.

```json
"resources": [
  {"type": "file", "file_id": "YOUR_FILE_ID", "mount_path": "/workspace/orders.csv"},
  {
    "type": "memory_store",
    "memory_store_id": "memstore_example",
    "instructions": "Record each finished report here."
  }
]
```

The store in this snippet omits `access`, so the agent can both read and write it.